**A colleague elsewhere has it, but this account doesn't**

Lena works in quality testing at a food manufacturer whose staff use Claude on a Team plan. A friend at a university showed her Claude's science tools, yet nothing like them appears in her work account, even after reloading.

The feature she saw is Claude Science, and its availability depends on plan and organization. It needs a paid Claude plan. On a Team or Enterprise plan, someone who can't find it should ask an Owner whether Claude Science is on for the organization, so Lena's next move is a message to her company's Owner. The answer may be that it can't be offered for now: Claude Science is in beta, and some Team and Enterprise organizations don't have access to it yet.